Minutes after starting to delete a storage destination in the Claude Console, an engineer at a florist's delivery-message writer opens the AWS console to remove Anthropic's permissions. The Amazon S3 bucket was customer-owned storage for Enterprise Frontier Safeguards (EFS), in beta on Claude Platform, and its status reads **Deleting**.

It's too early. Anthropic's access stays until the delete finishes, or until the Anthropic account team says to remove it.

When that moment comes, access is removed by removing the bucket's IAM roles with whichever tool created them. CloudFormation users delete the bucket's stack, and Terraform users run the removal command from their file's header. The florist's roles came from in-house scripts, so the engineer deletes that bucket's IAM roles with that tooling. Sealed Safety Data remains in the bucket until the company deletes it.